The curator of a botanical seed bank suspects that the cataloguing agent has noted some storage temperatures wrongly. So far, the only way the developer has checked is to start a conversation and ask the agent to recite what it remembers.

No session is needed. A Claude Managed Agents memory store (beta), the collection of text documents that an agent keeps across sessions, can be managed directly through the API. That covers review workflows, corrections to bad memories, and seeding content before any session has run. A review starts with a listing, here in Python:

```python
page = client.beta.memory_stores.memories.list(
    store.id,
    path_prefix="/",
)
for item in page.data:
    print(item.type, item.path)
```

Every item in `page.data` exposes `type` and `path`. The server defines the order of results, and that order is stable.